`check` is the container whose log you read when a new pod in a stalled Helm rollout of a Claude Enterprise MCP tunnel shows `Init:Error` or `Init:CrashLoopBackOff`:

```bash
kubectl -n mcp-tunnel logs <pod> -c check
```

For a certificate error, check the causes of `tls handshake failed`. For any other error, correct the value that it names and apply the change. Plain `CrashLoopBackOff` uses other containers: run `kubectl -n mcp-tunnel logs <pod> -c tunnel-client --previous`, repeat it with `-c mcp-proxy`, correct the named value, and apply the change. Adjust `mcp-tunnel` for another install name. Research preview tunnels need release 3.0.0 or later.